**Before I add the Cognito Forms plugin to Claude, I want to see exactly which tools it exposes. How many are there, and what are they called?**

The Claude marketplace listing for Cognito Forms names ten tools:

- `get_document`
- `get_entry`
- `get_entry_views`
- `get_file`
- `get_form_schema`
- `get_forms`
- `manage_entry`
- `provide_mcp_server_feedback`
- `set_form_availability`
- `get_entries_in_view`

Seven of the ten names begin with `get_`. The remaining three are `manage_entry`, `provide_mcp_server_feedback` and `set_form_availability`. The listing describes the plugin as a whole as a way to create forms, query submissions, pull files and documents, and make entry changes as responses come in, without leaving Claude.